`aws_account`, `org_id`, `principal_id`, and `request_tags` are values nested in the `https://sts.amazonaws.com/` claim of a token from AWS STS `GetWebIdentityToken`. The `request_tags` are whichever tags the caller passed. A federation rule in Claude Workload Identity Federation (WIF) can match on these values through a `condition` written in Common Expression Language (CEL), which gives finer control than role ARN and audience alone.